`subject_claim` selects the token claim that identifies a caller for one `auth.issuers` entry on a self-hosted Claude Managed Agents server. The default is `sub`, and a leading `/` makes the name a JSON Pointer into nested claims. Choosing any claim besides `sub` or `oid` brings `stable_subject` into effect. At its default of `false`, agent tokens (issued by the agent identity feature) omit `actor_sub` and `actor_iss`. A value of `true` confirms that the provider never changes a person's value of that claim and never gives it to someone else. The server doesn't check that confirmation.